A life sciences researcher who has worked through the earlier steps of choosing a scientific problem still needs to pull that work into one coherent project plan and a strategy for communicating it. In the Bio-Research plugin (GitHub repository anthropics/knowledge-work-plugins), the scientific-problem-selection skill assigns that task to its last individual skill, which yields a complete package showing careful problem selection and rigorous planning. That closing step is called "Skill 8: Integration and Synthesis."